**Questions about monitoring Claude Managed Agents on Amazon Bedrock**

These answers apply to the beta on Amazon Bedrock, which AWS operates and bills.

*Can a webhook tell my application about a session?*
No. Webhook notifications aren't offered on Amazon Bedrock. Session outcomes, dreams, dynamic workflows, fast mode, credential vaults and GitHub repository resources are missing as well.

*Can I give a session a budget?*
Session budgets aren't available. Your application has to track the `usage` field of each session, which C# and Go call `Usage`.

*My agent should run every morning. Which feature starts it?*
Use Amazon EventBridge Scheduler to start the sessions. It takes the place of scheduled deployments, which Amazon Bedrock doesn't have.

*Does the permission policy affect the number of model requests?*
It can. A permission policy governs whether a tool call needs approval. Under the `auto` policy, Claude Managed Agents may send additional model requests to evaluate a call. For how AWS charges for these, read the Charges section of AWS's guide to Claude Managed Agents.

*Why do my logged `agent.custom_tool_use` events lack `evaluated_permission`?*
No custom tool on the agent has a policy. The field is missing unless at least one custom tool sets `permission_policy`. In Java and PHP the names are `evaluatedPermission` and `permissionPolicy`. In C# and Go they are `EvaluatedPermission` and `PermissionPolicy`.

*Will a session that is waiting for approval time out?*
The wait has no time limit. It ends when your client answers the confirmation request or interrupts the session, and each confirmation needs a request of its own. On AgentCore Runtime, the session's container and its files might not last through a long wait.